**Forcing a tool call while extended thinking is on**

*I want Claude to think first and then always call one particular tool. With extended thinking enabled and `tool_choice` naming that tool, the Claude API returns a 400. Would `any` get around it?*

No, `any` fails the same way. Extended thinking (thinking type `"enabled"` with `budget_tokens`) doesn't combine with forced tool use, and both a named tool and `any` count as forcing. Either one triggers this `invalid_request_error`:

```text
Thinking may not be enabled when tool_choice forces tool use.
```

The two `tool_choice` settings that work alongside extended thinking are `auto` and `none`. Since you want the tool to be usable, change `tool_choice` to `auto` and resend the request.